**Product planning memo: how three chat features interact with Claude prompt caching**

Our study assistant calls the Claude Messages API with four explicit cache breakpoints (`cache_control` markers), placed on tools, instructions, course documents and conversation history, in that order. Each breakpoint closes a cached segment. One rule governs the estimates below: a change at a breakpoint invalidates that segment and whatever follows it, and earlier segments remain usable.

**Feature 1: follow-up questions.** A follow-up adds a turn at the end and touches nothing before it. All four segments are reused, so this feature needs no special handling.

**Feature 2: "edit my earlier question."** This alters the conversation while the tools, instructions and documents stay identical. Three segments are reused, and the conversation segment is invalidated.

**Feature 3: changing the instructions partway through a session.** The instructions are the second segment. Under the forward rule, only the tools segment ahead of them stays valid, and the documents and conversation behind them are invalidated even though their text is unchanged.

**Error risk for features 2 and 3.** Both edit earlier content during a conversation, as swapping the course documents would. On Claude models with preserved thinking, a request that edits earlier content can be answered with a 400 error when it sends thinking blocks back.

**Recommendation.** For conversations on models with preserved thinking, build features 2 and 3 so that the change arrives in a new message and the earlier content is left as sent. A new message appended this way also falls under the feature 1 case, in which all four segments are reused.